**Q: So Sentry's Seer only does anything when a developer asks it for help, correct?**

Not correct. Seer, Sentry's AI debugging agent, works in two ways. In the background, it finds the root causes of the most actionable bugs and fixes them. It also helps developers in real time. According to Anthropic's case study on Sentry, both modes run on the same Claude Managed Agents infrastructure. Managed Agents is Anthropic's suite of composable APIs for building and deploying cloud-hosted agents, and in Sentry's workflow it runs the Claude agent that receives Seer's diagnosis, implements the code change and creates a pull request.